**A colleague says I can paste the digest into our pre-3.1 Argo CD chart source for the Claude Enterprise MCP tunnel. True?**

No. Before Argo CD 3.1, you deploy the MCP tunnel chart from a source that has a `chart` field, and that kind of source accepts only a version. Pinning by digest in `targetRevision` with an `oci://` source is for Argo CD 3.1 or later.

On the older releases, pin the chart you verified in two moves. First, copy it to a registry that you control and that has immutable tags. Second, set the exact chart version in the Application's source, using your copy.